Supplying tools in a Claude API request does not mean that a tool call will come back. With no `tool_choice` parameter in the request, the decision to call a tool belongs to Claude, and a response may contain no call at all. A mail assistant that must invoke `send_email` therefore needs a check after each response and a retry whenever the call is missing. This default mode has a name: it is `tool_choice` `{"type": "auto"}`, and writing that value explicitly gives the same behavior as omitting the parameter.